**Setting Claude Desktop's configuration re-check interval**

The interval at which Claude Desktop re-checks its configuration became a managed setting in the 2026-09-04 release, v1.46388.1. Its value is an integer. Non-MDM users and Bootstrap configurations place it at the JSON path `lifecycle.configRecheckIntervalMinutes`, the same `lifecycle` object to which that release moved `relaunchEnforcementHours`. For device management, the key is simply `configRecheckIntervalMinutes`.